**HTTP 400 from an unscoped key in a Claude Security CI job**

An HTTP 400 failure is what an unscoped Claude API key produces in this job, since such a key is not limited to one workspace. The remedy is to select the workspace in the key's form when creating it in the Claude Console, preferably a standalone workspace used for this job only and given a monthly spend limit, in place of the Default Workspace. Stored through **Settings** → **Secrets and variables** → **Actions** as the repository secret `ANTHROPIC_API_KEY`, the key then authenticates the GitHub Action of the Claude Security plugin for Claude Code.